A real-estate assistant on Claude Opus 4.5 looks up listings with tools. To shrink payloads, Hana's code strips the reasoning from the latest assistant message before sending the conversation back with the lookup results. Requests succeed, but the follow-up responses arrive with no reasoning.

Extended thinking (thinking type `"enabled"` with `budget_tokens`) has a rule about turn structure that explains this. The final assistant turn of the request has to start with a thinking block, the content block that holds the model's reasoning. If it doesn't, the Claude API still serves the request, but with thinking off.

Since the request goes through, the missing thinking is the symptom to watch for. Hana's fix is to leave the thinking block at the start of the final assistant turn when she sends the tool results back to Claude Opus 4.5.